**Q: My understanding is that the litigation-legal interview shows you what's still unanswered before it saves anything final. Is that right?**

Yes. Before writing the practice profile, the CLAUDE.md configuration that the plugin's skills read, the cold-start-interview skill in anthropics/claude-for-legal tells Claude to review every captured answer. Claude is to list any questions that were skipped, were answered with placeholders, or produced a contradiction. The scripted wording is: "Before I write your practice profile, here's what's still open: [list]. Want to fill any of these now, or leave them as placeholders?" The skill then has Claude wait for your decision.